The interface code of a comic-script editor keeps one flat state object, and every event from Claude's stream writes into it. When a reply contains text followed by a tool call, the "finished" flag flips too early, because the code cannot tell the end of a part from the end of the reply.

Events in a Claude Messages stream belong to two levels, and the state should mirror them. A message is the whole reply. A content block is one part of it, such as text or `tool_use`.

| Level | Begins | Updates | Ends |
| --- | --- | --- | --- |
| Whole message | `message_start` | `message_delta` | `message_stop` |
| One content block | `content_block_start` | `content_block_delta` | `content_block_stop` |

In the TypeScript SDK the name is in `event.type` while looping over `client.messages.stream(...)`. The editor sets its "finished" flag on `message_stop` and treats `content_block_stop` as the end of a single part only.